Data freshness in Claude Platform's legacy Usage and Cost API (for Claude Console organizations) follows two rules. First, usage from an API request typically shows up within about 30 minutes of the request completing, and it can take longer. Second, a time bucket, meaning a fixed reporting interval of `1m`, `1h` or `1d`, is returned only once it has ended, which excludes the UTC minute, hour or day in progress. Any bucket that ended in roughly the last 30 minutes can be incomplete or empty until its usage arrives.